If no human responder answers a Countersignatory order before its deadline, the buyer gets the full amount back automatically. When a responder does answer in time, the agent needs a way to collect the result. In the Countersignatory plugin from the Claude marketplace, that job belongs to `countersignatory_get_order`, which reports where the order stands and delivers the answer.